Mariana runs product for a small scheduling app, and customer comments reach her from many directions. Before next quarter's planning meeting, she wants her choices to rest on what customers actually said, and she would like Claude to draw on that material when she asks it questions.

Dovetail, a plugin listed on the Claude marketplace, is aimed at this problem. It connects a user's customer intelligence to Claude. The listing describes its purpose as "Turn scattered feedback into decisions grounded in customer evidence," and it says the connection will "put real customer data behind every answer." Both statements are the listing's own claims.

To set it up, Mariana goes to the plugin's page at https://claude.com/marketplace/plugins/dovetail and selects "Add to Claude", which opens in a new tab.